Local sessions from several organizations can appear in one listing from Anthropic's Compliance API, with the scope set by which organizations the caller's key may read. The request is a GET to the `local` path under `/v1/compliance/apps/sessions`, and Anthropic's reference gives this operation the name "List local sessions":

```http
GET /v1/compliance/apps/sessions/local
```